An empty search result is different from an unreachable system, from data still to come and from a match on someone else, and the estate-and-tax-brief skill in Anthropic's Claude for Financial Advisors plugin keeps them apart. Where a system was reached and searched but has nothing for the household, the brief gets no placeholder sentence, no "— pending" marker and no candidate question, and the read is not sent again. The required wording is "Nothing found in [system] for [household] — searched [what the read reports it searched]", and the subagent status that calls for it is `NOTHING FOUND`.